**Q: I added `batch_tool` to my Claude API request, but Claude skipped it and called my tools directly. Did I set it up wrong?**

That outcome is valid. When a batch tool (a meta-tool wrapping several calls to your other tools) is available, Claude may put the calls inside one `batch_tool` invocation or call the underlying tools in parallel directly. Both give you every call in one turn. `claude-sonnet-5-5` took the direct route in the Claude Cookbook's recorded run. Handle both shapes, as in this Python helper:

```python
import json

def process_tool_call(tool_name, tool_input):
    if tool_name == "get_weather":
        return get_weather(tool_input["location"])
    elif tool_name == "get_time":
        return get_time(tool_input["location"])
    else:
        raise ValueError(f"Unexpected tool name: {tool_name}")

def process_tool_with_maybe_batch(tool_name, tool_input):
    if tool_name == "batch_tool":
        results = []
        for invocation in tool_input["invocations"]:
            results.append(
                process_tool_call(invocation["name"], json.loads(invocation["arguments"]))
            )
        return "\n".join(results)
    else:
        return process_tool_call(tool_name, tool_input)
```

`get_weather` and `get_time` are your own functions.